On his first day contributing to the Claude Agent SDK for Python, a computer science student runs the tests that talk to the live service. He expects them to be passed over quietly because he has no credentials configured. They fail instead, with this message: "ANTHROPIC_API_KEY environment variable is required".

That behavior is documented. The end-to-end tests in the repository's `e2e-tests/` directory run against the actual Claude API, so they require a valid Anthropic API key. When the `ANTHROPIC_API_KEY` environment variable is not set, they fail, and they will not skip. He fixes it by exporting the key in his shell before starting the tests:

```bash
export ANTHROPIC_API_KEY="your-api-key-here"
```

He replaces the placeholder between the quotes with his own key and then runs the tests again.